Following an acquisition, a grocery chain needs Claude in the new subsidiary's Slack. Manual changes are locked, and the integration developer is asked whether the lock must come off first.

That depends on the route. Claude Tag read-only mode, part of the beta Claude Tag API for Claude Enterprise organizations only, treats Slack workspaces and Enterprise Grids as follows while it is on:

- An organization owner can make a new connection to a workspace or to a Grid.
- Adding a workspace of an already connected Grid by hand is refused, even for an owner.
- Using Claude in a Grid workspace for the first time is allowed, and it sets that workspace up automatically.

So if the subsidiary has a separate workspace, the owner connects it. If its workspace sits inside the chain's connected Grid, someone simply uses Claude there.